**Is there a way to manage a vault credential in Terraform, and will the secret come back when I read it?**

Yes, the Anthropic Terraform provider, installed from the source address `anthropics/anthropic`, has a resource for this called `anthropic_beta_vault_credential`. Each instance of it represents one credential stored in a vault. As for reading the secret back, you can't: the credential's sensitive fields are never returned in responses. The provider manages an Anthropic organization and Claude Managed Agents resources as code, and it is in public beta, so Anthropic warns that breaking changes may require updates to your configuration.